**Q: Does `mcpPersistentAlwaysAllowEnabled: false` do anything for Code sessions in Claude Desktop? I remember it not touching them.**

Your memory describes releases before October 15, 2026. In Claude Desktop v2.42304.0 (2026-10-15), the managed configuration key `mcpPersistentAlwaysAllowEnabled` set to `false` began to also apply to Code sessions. The change covered three kinds of session: Code sessions running on the device, sessions in WSL, and sessions over SSH.

An organization that already deployed `false` did not need a separate key for this; the existing value extended to Code sessions once a device ran v2.42304.0. If developers notice different behavior from one machine to another, compare their Claude Desktop versions against that release.